**Team memo: keeping effort consistent between the Messages API and Managed Agents**

Our prototype calls the Messages API directly, and the production version will run on Managed Agents. Effort, the setting for how many tokens Claude spends per response, is configured differently in the two products.

The Messages API reads it from `output_config.effort` on each request. The prototype's Python call looks like this:

```python
response = client.messages.create(
    model="claude-opus-5-6",
    max_tokens=4096,
    messages=[{"role": "user", "content": "Summarize the open tickets: ..."}],
    output_config={"effort": "medium"},
)
```

Removing `output_config` from that call would change nothing. With no value, the model's default applies, Claude Opus 5.6 defaults to `medium`, and stating a default behaves identically to omitting it. Claude Opus 5.5, Claude Sonnet 5.6 and Claude Haiku 5.5 share the `medium` default, while the remaining supported models default to `high`.

Managed Agents offers two places for the setting: `effort` on the agent's model object, or `effort` in a session's model override. A default level applies there too when nothing is set, but for some models it isn't the same as the Messages API default. To keep production at the level we tested, we will write `effort` explicitly on the agent's model object.

Models that accept effort, by family:

| Family | Model IDs |
| --- | --- |
| Fable | `claude-fable-5-2`, `claude-fable-5-1`, `claude-fable-5` |
| Mythos | `claude-mythos-5-2`, `claude-mythos-5-1`, `claude-mythos-5`, `claude-mythos-preview` |
| Opus | `claude-opus-5-6`, `claude-opus-5-5`, `claude-opus-5`, `claude-opus-4-8`, `claude-opus-4-7`, `claude-opus-4-6`, `claude-opus-4-5-20251101` |
| Sonnet | `claude-sonnet-5-6`, `claude-sonnet-5-5`, `claude-sonnet-5`, `claude-sonnet-4-6` |
| Haiku | `claude-haiku-5-5` |